When a remote MCP server's metadata names several authorization servers, order matters for Claude. The one listed first is the only one that Claude's OAuth client uses, so a server placed second or third plays no part in sign-in. A developer building a connector for claude.ai, Claude Desktop, Claude mobile, Claude Code, or Cowork should put the authorization server meant for Claude at the top of the `authorization_servers` list.